The Activity Feed of the Compliance API records three Claude Files API operations when an organization's Compliance API is on. It covers operations made from the Claude Console, a CLI sign-in, or a Developer API key. Each has its own activity type:

| Operation | Request | Activity type |
| --- | --- | --- |
| Upload | `POST /v1/files` | `platform_file_uploaded` |
| Content download | `GET /v1/files/{file_id}/content` | `platform_file_content_downloaded` |
| Deletion | `DELETE /v1/files/{file_id}` | `platform_file_deleted` |